Input tokens per minute and output tokens per minute became the token-based rate limits for the Claude Messages API on November 20, 2024. They replaced the earlier tokens per minute rate limit, which had been a single limit. After the update there were two limits in its place, one measuring input tokens and the other measuring output tokens.